Searching a Claude Code session transcript for auto mode's individual classifier requests turns up nothing, because they aren't recorded there. Their usage is counted elsewhere. For people who authenticate with credentials like an API key, cloud account, or Enterprise `/login` sign-in, and who run v2.1.326 or later, the classifier requests that Claude Code sends itself are part of the OpenTelemetry totals and the totals in `/usage`.